**Topping up a paused session: is my script doing it right?**

*It adds a fixed amount to the previous cap, then waits before sending something to restart the Claude Managed Agents session.*

Two parts need adjusting. The reference point is the session's consumed list cost, not the previous cap. A new budget works as long as it is above what has been consumed, whether it lands higher or lower than the old cap, so compute the top-up from the tracked list cost in `session.usage`. Keep in mind that budget amounts are in cents ("500" is $5). The restart step can go as well: once the budget update is accepted, the paused work picks up on its own, and no event resumes a session at its cap anyway.